A fleet-maintenance dashboard reads mechanics' free-text notes and needs three things from Claude: records in one fixed shape, a severity label for each note, and no chatty first sentence. Until now the developer got all three by typing the first characters of Claude's answer himself. That prefill approach fails with a 400 error on Claude 4.6 and later models and on Claude Mythos Preview.

One Claude Platform feature covers all three needs. Structured outputs is designed specifically to make Claude's responses follow a schema that the developer supplies. It replaces prefills that forced a format such as JSON or YAML, it is one of the two suggested routes for classification (the other is a tool with an enum field of valid labels), and it is an option for removing preambles. He describes the record as a schema and drops the trailing assistant message.